The Insider One plugin in the Claude marketplace, which queries the Insider One CDP and APIs using natural language, lists three tools:

```
list_email_campaigns
get_email_campaign_analytics
get_email_overall_analytics
```

All three names contain the word `email`. One begins with `list` and refers to campaigns, while the other two begin with `get` and end in `analytics`.